Claude for Law School Clinics is the `legal-clinic` plugin in Anthropic's GitHub repository anthropics/claude-for-legal. It is built for law school clinics, meaning institutions where law students, under the supervision of clinical professors, provide free legal services to people who can't afford representation. The plugin's README names immigration, housing, family law, consumer protection, criminal defense and civil rights as the kinds of work such clinics take on.